Cowork and Microsoft 365 are the Claude surfaces that Anthropic's Claude Science product guide names for adjacent document and regulatory work. According to the guide, these surrounding surfaces pick up the document load once results leave the lab. A condition comes with that handoff: qualified human review takes place before anything enters a regulated record.